**Adspirer Ads Agent: what the plugin is and how it is set up**

Adspirer, also called Adspirer Ads Agent, is a plugin listed in the Claude marketplace. Its purpose is cross-platform ad management: a user runs advertising campaigns on four platforms, Google Ads, Meta Ads, TikTok Ads and LinkedIn Ads, by describing what they want in natural language.

The plugin supplies 91 tools. They fall into four areas of advertising work: keyword research, campaign creation, performance analysis and budget optimization. All 91 are accessible conversationally, so the user reaches them by talking to Claude.

Access to the user's advertising accounts goes through the user's Adspirer account. The connection uses OAuth 2.1 authentication, a standard for granting one service access to an account held with another.

Because campaigns spend real money, the plugin ships with a built-in best practices skill that guides campaign creation. The skill contributes three things. It provides platform-specific workflows, it covers budget minimums, and it adds safety confirmations. According to Adspirer's listing, this guidance ensures that the user always confirms before spending real money.

Taken in order, the pieces work like this: the Adspirer account and OAuth 2.1 provide the link to the ad platforms, the 91 tools carry out research, creation, analysis and optimization, and the best practices skill shapes how a new campaign is built and confirmed.